**Q: I assumed every admin has to type in the GitLab address by hand when setting up the Claude Tag connector. We're just on regular GitLab.com, so what should I enter?**

You have nothing to enter for the address. In Claude Tag's **Connect GitLab** form, `gitlab.com` is already preset under **Allowed websites** for GitLab SaaS, so a GitLab.com team pastes Claude's personal access token and clicks **Connect**.

The manual step belongs to self-managed GitLab. An admin connecting a self-managed instance opens the form's **Advanced** tab and adds that instance's hostname under **Allowed websites**, since the preset is for GitLab SaaS. Self-managed instances also need to be reachable from the public internet; in an Anthropic-hosted environment, one on a private network without a public address can't be connected.